# What a Claude data export contains

A data export from Claude is mainly a record of conversations and account information. It holds your conversation data, the user data for your account, and any voice recordings you have shared with Anthropic. Saved monthly recaps are included, with some exceptions. The original files you uploaded are left out, and the saved Personal Finance dashboard is not yet part of the export.

Artifacts appear as references. The export gives a list with one link per artifact, and entries can also carry the title, description, type, dates, view counts, and the number of people the artifact is shared with. Two groups are missing from the list: deleted artifacts, and legacy artifacts, meaning those made in a chat before September 16, 2026. The text of a legacy artifact can usually be found in its chat.

The substance of an artifact is not exported. Its text, files, saved data, comments, and earlier versions are all excluded, as are files uploaded to it. Saved data is in transition: Anthropic is removing artifacts' saved data from exports, so an export may still contain it until the change reaches your account.

Profile activity forms a third group. The export includes your Claude profile, along with a list of the artifacts you added, or asked to add, to your profile or to Explore. It also records your hearts. Each heart shows when you gave it, and the artifact's link accompanies it if that artifact is still public.